**Your CA survives a second setup run on Docker Compose**

Running setup again to correct a Claude Enterprise MCP tunnel's domain or ID leaves the install's certificate authority (CA) in place on Docker Compose. The setup component looks for a CA and retains one that it finds. It looks in the same location where it puts its output, namely its CA and the server certificate for the proxy. That location is `data/` in the deployment directory.